**`priority` on a BigQuery query job**

`priority` is a field in a BigQuery job's `configuration.query` object, and it has two values. `INTERACTIVE` is the default and counts against the concurrent-query limit. `BATCH` is queued and has no concurrency limit, though it may wait. These descriptions come from the bigquery-api skill in Anthropic's claude-tag-plugins repository, whose sample configuration sets the default explicitly:

```json
"priority": "INTERACTIVE"
```